The Plugins API, the part of the Claude API that includes Get Plugin (`GET /v1/organizations/plugins/{plugin_id}`), is offered to Claude Enterprise organizations only. Two kinds of organization are explicitly excluded. The first is a Claude Platform organization, also called a Claude Console organization. The second is any organization that has HIPAA readiness enabled. The restriction applies to the Plugins API as a whole, so retrieving a single Plugin by its ID is subject to it as well.